Groups in Claude Enterprise are managed at the level of the parent organization, and they propagate to every child organization under that parent. As a result, a group viewed from one organization may list people who belong to sibling organizations. Their presence in the list doesn't give them access to your organization. When a custom role (a set of permissions that the organization defines) is assigned to a group, it grants capabilities only to the group members who are part of your specific organization.